**`inferenceTokenWindowHours` in Claude Desktop on 3P**

`inferenceTokenWindowHours` ("Token cap window") sets how many hours each token cap window lasts. It accepts an integer from 1 to 720, has existed since version 1.2581.0, and is used with `inferenceMaxTokensPerWindow`, the per-user token limit. When a window ends, the count returns to zero. A user's next window begins the first time they use the app after the previous one ended, so a value of 24 does not run from midnight to midnight.